A purchasing agent emails a sheet-metal shop asking for a lower price on a quote sent last week. The shop's estimator wonders whether to start a fresh document with the new number.

The quote-build skill in Anthropic's Claude for Manufacturing plugin, which prices make-to-order jobs, answers this in Step 9, its negotiation loop. When a customer counters, the skill tells Claude to revise the existing quote in place and to preserve a change record of what moved and why. Its reasoning is that "a counter is not a new quote." A plant that treats each counter as a new quote ends up with four versions in circulation and no record of what was conceded. The estimator therefore keeps one quote, and the revision history, one of the skill's outputs, states each change and its reason.